Every project at Jonas's agency uses pnpm, and the folder he is working in already holds a few files. He has two concerns before letting Claude scaffold an agent there: that it will switch him to a different installer, and that it will create files without looking at what is present.

The `/new-sdk-app` command, part of the Agent SDK Development Plugin (agent-sdk-dev) in anthropics/claude-plugins-official and used to create Claude Agent SDK applications, has an instruction for each. It tells Claude to use the user's preferred package manager, naming npm, yarn or pnpm for TypeScript and pip or poetry for Python. Jonas can state his preference at the tooling question, where Claude is told to confirm the tools with the user. The command also says: "Always check if directories/files already exist before creating them".